`./CLAUDE.local.md` holds local instructions in Claude Code: personal preferences that are specific to one project. Examples include your sandbox URLs and your preferred test data. The file applies only to you and only in the current project, unlike the team-shared `./CLAUDE.md`. Add it to `.gitignore` with this line:

```
CLAUDE.local.md
```